**Recipe: a first beta call to the Claude API from Java**

*Goal.* Send a Messages request with context editing, a beta feature, switched on, using the Anthropic Java SDK.

*Background.* Beta features of the Claude API are available before general release, so that early feedback can be collected and new functionality tested. A request opts in to one by carrying its beta header. In Java, those headers are values of the class `com.anthropic.models.beta.AnthropicBeta`.

*Steps.*

1. Import the request and response types from the beta package: `com.anthropic.models.beta.messages.MessageCreateParams` and `com.anthropic.models.beta.messages.BetaMessage`. A class with the same simple name, `com.anthropic.models.messages.MessageCreateParams`, serves non-beta requests, so check which one the editor picked.
2. Add the header with `.addBeta()` while building the parameters. For context editing the constant is `AnthropicBeta.CONTEXT_MANAGEMENT_2025_06_27`, whose name says "context management", not "context editing".
3. Send the request through the client's `beta()` method, which is the way in to most beta API features.

```java
import com.anthropic.client.AnthropicClient;
import com.anthropic.client.okhttp.AnthropicOkHttpClient;
import com.anthropic.models.beta.AnthropicBeta;
import com.anthropic.models.beta.messages.BetaMessage;
import com.anthropic.models.beta.messages.MessageCreateParams;
import com.anthropic.models.messages.Model;

void main() {
    AnthropicClient client = AnthropicOkHttpClient.fromEnv();

    MessageCreateParams params = MessageCreateParams.builder()
        .model(Model.CLAUDE_OPUS_5_6)
        .maxTokens(1024L)
        .addBeta(AnthropicBeta.CONTEXT_MANAGEMENT_2025_06_27)
        .addUserMessage("Hello, Claude")
        .build();

    BetaMessage message = client.beta().messages().create(params);
}
```

*Compiling on an older JDK.* The bare `void main()` is a JDK 25 compact source file. The SDK itself supports Java 8 and later, and the API calls are identical on every supported JDK. On an earlier version, place the body inside `public static void main(String[] args)` within a class.